Grace administers Claude for a mid-sized publisher. A colleague asks her to flip the organization's switch for Routines in Claude Code on the web, but her notes describe a location where she can no longer find the toggle.

The setting was moved. In the Claude Code 2.1.280 release (September 22, 2026), the admin Routines on/off setting for Claude Code on the web was changed to live under Admin settings → Capabilities → Remote sessions. Grace can open Admin settings, choose Capabilities, then Remote sessions, and turn Routines on or off there.

She also has a second route. With that release, the Claude Code admin page gained a link to the setting, so she can follow it from there. Her internal notes should be updated to the new path.